**Q: Our `read_page` results are enormous on a big dashboard. Does the Claude API trim them, or should we quietly cut them off ourselves?**

Trimming is your job, and it shouldn't be quiet. For the browser use tool (`browser_toolset_20260801`), the API doesn't enforce output conventions. Your executor, the code that runs the calls, should cap the accessibility tree text at 50,000 characters and say in that text that the cap was hit.

Seeing that notice lets Claude narrow the read with two optional inputs. `depth` limits how deep the tree goes, with a minimum of 1 and a default of 15. `ref` restricts the read to one element's subtree. A narrower follow-up input could be:

```json
{ "depth": 5, "ref": "ref_2" }
```